**Timezones for Claude Tag schedules**

Claude Tag schedules run in UTC, so name the timezone when you set up a routine (a recurring job) in Slack, as in "every weekday at 9am Pacific". If your message has no timezone, Claude uses the one on your Slack profile. To confirm the time Claude set, send this command:

```text
@Claude !scheduled
```

The resulting list shows schedules in UTC.